**Python SDK v1.0: HTTP library and interpreter requirement**

The v1.0 release of the Python SDK for the Claude API came out on August 20, 2026 and changed two foundations of the package. Its HTTP layer, the part that sends requests over the network, moved from `httpx` to `httpx2`, which is a maintained fork that stays API-compatible with `httpx`. The release also raised the interpreter requirement, so v1.0 needed Python 3.10 or later.